**`beta.messages.create()`, token counting and thinking in the TypeScript Vertex SDK**

The method `beta.messages.create()`, which sits in the beta namespace, was added to the Anthropic TypeScript Vertex SDK in version 0.5.0 on 2024-10-22.

```ts
beta.messages.create()
```

The next two feature releases of this Google Vertex package extended it further. Version 0.6.0 (2024-12-17) added support for token counting, and version 0.7.0 (2025-02-24) added claude-3.7 together with support for thinking.